**Questions and answers on AI-accelerated attacks, per Anthropic's "Zero Trust for AI agents"**

*What is this document?*
It is a guide that Anthropic published on May 27, 2026, tied to the Claude Security product and written for security and risk leaders. It lays out a practical framework for enterprise deployment of autonomous AI agents, spanning the new threat landscape, a tiered Zero Trust architecture, and defensive operations designed for AI-accelerated attacks.

*How much faster are exploits arriving?*
Anthropic stated that frontier AI models are shrinking the time from vulnerability to exploit from months to hours.

*Does that speed favor defenders?*
It favors both sides. Defenders using these tools find and fix bugs sooner, but attackers who use them also move faster, and so do attackers who simply wait for a patch and reverse-engineer it into an exploit.

*Is this a prediction?*
Anthropic said it is not a future concern, since models can already uncover serious vulnerabilities that human reviewers and traditional tooling overlooked for years.

*How should security operations respond?*
The guide covers how to run Agentic SOAR, its name for agentic security operations, quickly enough to contend with AI-accelerated attackers. It also covers compliance alignment for regulated industries including healthcare, finance, and government.

*Which organizations does Anthropic expect to fare best?*
Its forecast names two traits: fundamentals strong enough that AI-assisted scanning finds fewer bugs in the first place, and agent deployments architected for breach from day one.